**`$.prompt.suggest` in the Claude Code VS Code extension**

`$.prompt.suggest` is the JavaScript call a Claude Code mod uses for prompt suggestions, and it shows nothing in the VS Code extension's chat panel. There the call resolves with `isShown: false`. The panel keeps the prompt box's dim suggestion text for Claude's own suggestions, which leaves no place for a mod's text. A mod built for both the terminal and the panel has to account for this result.